Cancelling the iOS subscription and waiting until the billing period has ended are the two prerequisites for upgrading an existing Claude organization to Team in place when Pro or Max was bought through Apple. Skipping them leads to the default result, a new Team organization separate from the old one. Third parties aren't permitted by Apple to cancel such subscriptions, which is why Apple App Store subscribers follow this different path.